**Two Messages API requests, two ways to count tokens**

Consider two traced Claude Messages API requests. The first has OpenTelemetry spans from the API, so its tokens come from those, and the Anthropic SDK's client span is skipped. The second has no API spans, so the SDK span is the one to sum: take `gen_ai.usage.input_tokens` plus `gen_ai.usage.output_tokens`, and when the API compacted the context, include `anthropic.usage.compaction.input_tokens` and `anthropic.usage.compaction.output_tokens` as well. The SDK span in question is `anthropic.messages.create` of kind `CLIENT`.